**Recognizing a task handle in an MCP `tools/call` reply**

A client that supports tasks calls the `get_weather` tool for New York, and the reply's `result` contains a task ID, a status and timing values at its top level:

```json
{"resultType": "task", "taskId": "786512e2-9e0d-44bd-8f29-789f320fe840", "status": "working", "statusMessage": "The operation is now in progress.", "createdAt": "2025-11-25T10:30:00Z", "lastUpdatedAt": "2025-11-25T10:40:00Z", "ttlMs": 60000, "pollIntervalMs": 5000}
```

The value `"task"` in `resultType` identifies this object as a `CreateTaskResult`, meaning the server will process the call asynchronously. The example belongs to the Model Context Protocol (MCP) Tasks Extension proposal SEP-2663, created 2026-04-27. That SEP is Final, and the current specification is authoritative.